The Claude Tag API includes endpoints for two parts of an Access bundle: its GitHub repositories and its plugins. Both parts can be read, and both can be replaced. These endpoints arrived on December 3, 2026, are in beta for Claude Enterprise organizations, and use the following beta header value:

```
experimental-claude-tag-2026-10-21
```